**Q: So the run declared four phases, I saw events for three, and the result was `completed`. Should I be hunting for a dropped event or a "skipped" notification?**

Not on that evidence alone. In Claude Managed Agents (beta), a phase listed in a dynamic workflow run's `phases` may never start, even in a run that completes, and nothing is sent for it. Your client should accept the gap and shouldn't wait for all four.

Phase events are also weak evidence about outcomes. `workflow_run.phase_started` and `workflow_run.phase_ended` tell you which phase is open, and they don't say whether its work finished. To learn how the run ended, read `result.type` on `workflow_run.status_ended`, remembering that `completed` means the workflow finished and not that the work passed.